**What `inline-tools-2026-09-15` covers**

The beta header `inline-tools-2026-09-15` covers mid-conversation tool additions and removals on the Claude API, Claude Platform on AWS, Claude Models on Google Cloud (Anthropic managed) and Microsoft Foundry, for supported models such as Claude Opus 5.6 (not Claude Sonnet 5). Under this header, a `tool_addition` block is not limited to a `tool_reference`, which merely names a declared tool. Its `tool` field can carry a full definition in this shape, where `{...}` stands for the definition:

```python
{"type": "tool_definition", "definition": {...}}
```